`metadata` is an optional Map of String argument on `anthropic_beta_memory_store`, the Anthropic Terraform provider's resource for a container of agent memories. It holds key-value pairs for the owner's own use, such as the end user that the store belongs to, and the agent doesn't see them. A store has at most 16 pairs. Keys are 1 to 64 characters long, and values are at most 512 characters.